The irrigation agent at a commercial greenhouse runs its shell commands in containers on a machine in the packing shed. Its developer wants to add past conversations to the nightly backup, but he can't find where that machine keeps them.

His setup uses self-hosted sandboxes in Claude Managed Agents: he hosts only the sandboxes, and Anthropic runs the rest. Anthropic therefore stores each session's transcript, meaning its history, until he deletes it. Legacy zero data retention (Legacy ZDR) doesn't cover those transcripts.

The similarly named option that would put the history in his hands is self-hosted Claude Managed Agents. There he would run the server and its database as well as the sandboxes, and store transcripts himself, although model calls would still carry the conversation to his inference provider. To request access, he contacts his Anthropic account team.